# Timeline of a known issue article

This timeline follows a known issue article through the rules of the `/kb-article` skill in Anthropic's customer-support plugin (knowledge-work-plugins repository). A known issue article documents a known bug or limitation with a workaround.

**Drafting.** The writer fills in three fields: Status, Affected and Last updated. Status is Investigating, Workaround Available, Fix In Progress or Resolved. The sections Symptoms, Workaround, Fix Timeline and dated Updates follow. At this point the article is a Draft, the first of five lifecycle stages, meaning written and in need of review.

**Before publishing.** A peer reviews the new article, and an SME (subject matter expert) joins for technical content. Once live and available to customers, the article is Published.

**Every week while open.** The status of all open known issues gets updated. The skill's stated reason for keeping it current is that nothing erodes trust faster than a stale known issue article.

**Every month and quarter.** Wider checks run across the knowledge base. Monthly, a stale content check flags articles not updated in 6+ months, and an analytics review looks for low helpfulness ratings or high bounce rates. Quarterly, the support team audits top-traffic articles for accuracy, and a gap analysis identifies top ticket topics that have no article.

**When the fix ships.** The article is updated and marked as resolved.

**For 30 days after resolution.** It stays live for customers still searching the old symptoms.

**Remaining stages.** The lifecycle also includes Needs update (flagged for revision due to product change, feedback or age), Archived (no longer relevant but preserved for reference) and Retired (removed from the knowledge base).